**Does Claude Desktop verify that the launcher on an SSH host is really ours? I'd like to treat `claudeCodeProcessWrapperEnabled` as the enforcement point for our Amazon Bedrock sessions.**

It can't give you that guarantee. Claude Desktop learns about a corporate launcher, the program that starts Claude Code on the host, from the host itself, as the account that signed in. Two things follow. When a host reports no launcher, Claude Desktop can't make sure that it really has none. When a host reports one, Claude Desktop can't make sure that it's your organization's.

Turn on `claudeCodeProcessWrapperEnabled` in the device's managed profile, but enforce the rule with your own controls on the host, so that Claude Code doesn't run there without your launcher.